Over time, a translation bureau's Docker Compose setup for self-hosted Claude Managed Agents has grown beyond one file, and a former colleague gave the stack its own project name. The person doing the upgrade needs Compose commands that cover the whole stack.

Two environment variables handle this in the terminal where you run Compose commands. If the stack uses extra Compose files, list every one in `COMPOSE_FILE`. The list includes `docker-compose.yml` itself and any `docker-compose.override.yml`. A stack with an egress file looks like this:

```bash
export COMPOSE_FILE=docker-compose.yml:docker-compose.egress.yml
```

If the stack has a custom project name, export that name as `COMPOSE_PROJECT_NAME`. In the same terminal, also run `unset ANTHROPIC_BASE_URL ANTHROPIC_API_KEY ANTHROPIC_AUTH_TOKEN`, or Compose passes those values to the server, which uses them for model calls.